**Removing a built-in tool from chats in Claude Desktop on 3P**

An administrator who adds the entry `"WebFetch"` to take web fetch away will see it disappear from Chat conversations as well, except where Web Fetch is routed through the organization's own MCP server. Chat in Claude Desktop on third-party (3P) is governed by the built-in tool settings that also cover tasks and Code sessions, namely `disabledBuiltinTools` and `builtinToolPolicy`. Web tool entries allow finer scope, since one may exclude Code or target only Code.